Kwame joined a Go team and installed the shared Claude Code plugin on a fresh laptop. His teammates get diagnostics from Claude, while he gets none, even though the plugin is identical.

The plugin's `.lsp.json` declares an LSP server, the language server behind diagnostics and code navigation, with `"command": "gopls"`. A plugin configures the connection to that program but never installs it. Claude Code starts `command` by name, looking on the user's `PATH`, and if the binary isn't there the server fails to start.

To confirm, Kwame launches `claude --debug` and looks for a log line in this form:

```
LSP server <name> failed to start
```

The remedy is on his side: install `gopls` so that it can be found on his `PATH`. Plugin authors should tell users which binary they need.